**Questions from Claude Team and Enterprise members**

*Who decides whether I get memory?*
Memory lets Claude carry context from your chats into new conversations. On Team and Enterprise plans, the organization's owners control whether it is available.

*If it is available, is it already on for me?*
The answer turns on when the organization was created. For most organizations created on or after October 31, 2026 (Pacific Time), it begins on for each member, except for a member who previously turned it off with the same account. In an older organization, it stays off for you until you turn it on.

*Can I change it myself?*
Yes, members can switch memory on or off for themselves as long as it isn't turned off for the organization. Enterprise adds one condition: if your role is set to Custom, one of your custom roles must include memory.

*Can Claude look up something from an earlier chat?*
Chat search, which lets you ask Claude to find and reference previous conversations, is included with Team and Enterprise as well as Pro, Max, and Ultra, on the web, Claude Desktop, and the Claude Mobile apps. The exception is an Enterprise organization using customer-managed encryption keys. Its conversation content is encrypted, so past chats can't be searched.

*Does an incognito chat leave no record?*
Not on these plans. An incognito chat, opened with the ghost icon in the upper right corner of a new chat outside of a project, is temporary, stays out of your chat history, and is ignored by chat search. Every plan, from Free to Enterprise, offers it. On Team and Enterprise accounts, however, incognito chats are part of standard data exports and follow your organization's data retention policies.